An operations director let her assistant upload a dozen files and now asks two things: has anything been saved from them yet, and how can she see what each one contributed?

In the `onboarding` skill of the Claude for Manufacturing plugin, nothing from a file is acted on before the user's yes at Step 11. Mining values from documents counts as reading, and the profile is written once, after approval.

The setup summary answers her second question with one line per file, stating what it was identified as, which step it fed and what it supplied. The skill's example reads: *"`Fairview shifts 2026.pdf` — shift calendar; supplied the three shift start times (confirmed)."* A file that supplied a rate points to the approval draft without giving the value, and an unidentified file is listed as unidentified.